An admin configuring the Claude Office add-in is meant to see every allow or deny rule before any manifest gets generated. To that end, Claude is instructed to lay out the completed statements as a table showing each one's effect, action, resource and identifiers. Only after this read-back does the array move on to `/claude-for-msft-365-install:manifest`, the command that generates the customized add-in manifest XML, where it becomes the value of the `access_policies` key. The claude-for-msft-365-install plugin's access-policies command calls this closing step "Validate and hand off".